**Questions Engineering Managers Ask About Agentic Coding**

These answers summarize the position Anthropic takes in its article on the benefits of agentic coding, in which AI agents such as Claude Code carry out whole development tasks autonomously.

**Which benefit does Anthropic consider most strategic?**
It singles out breaking the linear relationship between system complexity and team size. Traditionally, more complex software demands proportionally more engineers, and communication overhead rises with them. Anthropic claims that ten engineers supported by agentic systems can tackle workloads that traditionally require twenty or thirty.

**Does that mean developers are replaced?**
Anthropic frames the effect as multiplying developers' effectiveness rather than replacing them. Developers focus on architecture, user experience and business logic while agents handle implementation details.

**Is there a customer result?**
Augment Code documented one. The company uses Claude on Google Cloud's Vertex AI, and one of its enterprise customers completed a project in two weeks. The customer's CTO estimated that traditional development would require four to eight months for the same project.

**How would planning change?**
Faster development alters project economics, according to Anthropic. Tasks that seemed too expensive become feasible, and technical debt gets resolved incrementally. A team can iterate faster and act on user feedback immediately instead of planning its sprints around implementation capacity.

**Is the technology still experimental?**
Anthropic says it has matured from an experimental concept to production-ready systems that developers can rely on every day.